A logistics company runs a nightly C# job that asks Claude to summarize the day's shipment exceptions. The platform team is handing the job a new key that belongs to a service account and covers the whole organization, and the developer asks whether dropping in the key is all that is required.

One more piece is needed. When an application calls the Claude API through the Anthropic C# SDK with a personal or service account API key scoped to the organization, it sets the workspace ID in the `anthropic-workspace-id` request header. The C# SDK has a per-request option for selecting a workspace.

So the developer gets the ID of the workspace the summaries should run under and has the job send it in `anthropic-workspace-id`. The same rule would apply if she tested with her own personal key scoped to the organization.